More comprehensive, precise and helpful generative AI-powered explanations throughout tax filing are what Anthropic's case study says consumers get from a pairing of two components. One component is Claude, which supplies natural language capabilities. The other supplies the tax domain expertise, and it is the proprietary tax knowledge engine of Intuit, whose flagship product is TurboTax.